Retrieval quality with Voyage AI embeddings can improve when the model is told which side of a search a text is on, because that information can lead to better dense vectors. The way to tell it is `input_type`, set to `"document"` for corpus texts and `"query"` for questions. Omitting the parameter or passing `input_type=None` is to be avoided in all retrieval tasks, RAG included. An HTTP request to the Atlas Embedding and Reranking API labels a corpus text this way:

```bash
curl https://ai.mongodb.com/v1/embeddings \
  -H "Content-Type: application/json" \
  -H "Authorization: Bearer $VOYAGE_API_KEY" \
  -d '{
    "input": ["Sample text 1"],
    "model": "voyage-4",
    "input_type": "document"
  }'
```